Effort is the primary way to trade intelligence, latency and cost on Claude Fable 5. Most tasks should start at `high`, the default. The most capability-sensitive workloads use `xhigh`, and routine work uses `medium` or `low`. Set a large `max_tokens` at `high` and `xhigh`. Lower settings on Claude Fable 5 still perform well, often beating what prior models achieved at `xhigh`. Reduce effort when a task completes but takes longer than necessary, or when a faster, more interactive style is preferred.